The README of a furniture assembly helper says it was built on "Claude 4" and later moved to Claude Opus 4.1. A contributor wants to add background reading and plans to use one link for both, reasoning that 4.1 must be folded into whatever covers version 4.

Anthropic publishes two documents here. Both are system cards, its detailed documentation of Claude models. The Claude 4 System Card treats the Claude 4 models as a group and lives at https://www.anthropic.com/claude-4-system-card. Claude Opus 4.1 has a card to itself, the Claude Opus 4.1 System Card, at https://www.anthropic.com/claude-opus-4-1-system-card.

The README therefore needs two entries. The group card belongs next to the original Claude 4 build, and the Opus 4.1 card belongs next to the note about the upgrade.